**The `console.url` setting on a self-hosted Managed Agents server**

`console.url` is the setting that lets risk detection emails from a self-hosted Claude Managed Agents server include a link to the console. Its value must be an `https` address made up of the scheme, host, and port only. Two log messages flag a bad value: `console.url is not an https URL` is fixed by using an `https` address, and `console.url carries a path` is fixed by removing the path. Restart the server afterward.